**I have 240,000 product descriptions for Claude to rewrite. Can I drop them all into one Message Batches API submission and walk away?**

Not in one batch. The Message Batches API, which processes Claude Messages API requests asynchronously at half price, accepts up to 100,000 requests or 256 MB per batch. With 240,000 items, the request count alone forces at least three batches. Check the size as well, because 256 MB is a separate ceiling: if each request carries a long prompt or images, a batch can reach 256 MB while holding far fewer than 100,000 requests. Split the work so that every batch stays within both limits, then submit each part as its own batch.